**What a domain list update changes in a multiagent session**

Updating the web domain lists on an idle multiagent session in Claude Managed Agents takes effect for every thread from that thread's next turn. One set of lists is left untouched, however. It holds the values that a subagent's definition had when the session was created, namely the own `allowed_domains` and `blocked_domains` of any agent listed in `predefined_agents` under `subagents`. This behavior concerns the `web_search` and `web_fetch` tools, and Managed Agents is in beta.